The `from` parameter of `GET /v1/compliance/transparency_log/consistency`, a beta Compliance API endpoint for the Access Transparency transparency log, gives the tree size of an earlier signed checkpoint that you hold. Valid values run from 1 through the latest checkpoint's tree size. Anything below 1 or above that size returns `400`. When `from` equals the latest checkpoint's tree size, the endpoint returns the empty proof.